**`SSH host key is not in your known_hosts file` in Claude Code**

`SSH host key is not in your known_hosts file` appears when you add a plugin marketplace (a catalog Claude Code installs plugins from) over SSH from a host you've never connected to. Claude Code clones with `StrictHostKeyChecking=yes`, so it refuses a host whose key you haven't accepted and does not accept the key automatically. Connect to the host once from your terminal, accept the fingerprint, and retry the add. For GitHub, the command is:

```shell
ssh -T git@github.com
```